**How one heavy burst can end your week**

A large workflow fanout or a similar spike of heavy work in Claude Code can use up a subscription's allowance for the whole week, even though the current session window hasn't yet reset. The reason is that usage is charged simultaneously to two allowances rather than to one after the other. Those two are the session allowance and the weekly allowance, and exhausting the second produces `You've hit your weekly limit`.